**Can I return `"decision": "allow"` at the top level of a hook's output in the Python Agent SDK?**

No. On `SyncHookJSONOutput`, the synchronous value returned by a hook callback, the top-level `decision` field is typed `Literal["block"]`, so `"block"` is its only allowed value. It is one of three optional decision fields:

- `decision` takes the value `"block"`.
- `reason` gives the reason for the block.
- `systemMessage` is a warning message for the user.

```python
from typing import Any
from claude_agent_sdk import HookContext


async def block_it(
    input_data: dict[str, Any], tool_use_id: str | None, context: HookContext
) -> dict[str, Any]:
    return {
        "decision": "block",
        "reason": "The check did not pass",
        "systemMessage": "A hook blocked this step",
    }
```

The value `"allow"` belongs to a different field, `permissionDecision`, inside the `hookSpecificOutput` of a `PreToolUse` hook.